App integration creation in the Claude Console, the registration step for App Attest authentication, has three prerequisites. You hold the admin role in your Claude Console organization, you have your Apple Developer Team ID, and the workspace you will bill does not have Anthropic Human Review turned off, since App Attest doesn't work in such a workspace. The workspace choice is final: an integration belongs to one workspace and can't be changed later. These rules apply to apps using `.appAttest` in the beta Claude for Foundation Models Swift package.